`results` on `client.beta().messages().batches()` fetches the results of a message batch in the beta part of the Anthropic Rust SDK. It takes `BatchResultsParams` and calls `GET /v1/messages/batches/{message_batch_id}/results`. Awaiting it returns `JsonlStream<BetaMessageBatchIndividualResponse>`, a stream type whose items are `BetaMessageBatchIndividualResponse` values, rather than the `BetaMessageBatch` that `retrieve` returns.

```rust
// params is a BatchResultsParams
client.beta().messages().batches().results(params).await
```